Paying twice for server tools is a risk when a Claude request is refused after those tools have run: any retry that starts the answer over can execute and charge them a second time. Continuing the partial answer avoids the repeat, which means sending the refused content as a final assistant message for the fallback model to pick up. With fallback credit (Messages API, beta), continuing is also the only way the `fallback_credit_token` works once server tools have run and the refusal reports `fallback_has_prefill_claim` as `true`.